Hana, a staff engineer, notices that her company's system descriptions have drifted out of date. Clusters were renamed, a service moved to another cloud project, and the written record still shows the old layout. She wants help both writing new pages and keeping them current.

In the incident.io plugin for Claude, this is the job of the architecture-author skill, which writes and maintains architecture docs. The plugin's listing defines these as the documents that say what each system is, where it runs and what it depends on. They also record the real names of things, such as cloud projects, clusters, namespaces and hostnames. The docs matter beyond human readers, because architecture docs are among the content that incident.io investigations draw on. A separate skill, architecture, answers questions about systems, so architecture-author is the one that fits Hana's writing and upkeep task.